Suppose a team moves its Claude Enterprise MCP tunnel to a new cluster by adding an install of the tunnel stack there and then removing the old install. The new cluster has to stay connected while the old cluster's access is revoked. That works directly if the two installs were given separate connect tokens, which is the recommended setup for any tunnel on several clusters or hosts. If both share one connect token, the team keeps that token through the removal and afterward replaces it on the install that remains.